Nobody asks for the itinerary review in the road trip planner quickstart from anthropics/claude-quickstarts. A fresh day-by-day plan goes to the reviewer while a short factual reply skips it, and that rule is set by the system prompt of the planner, an agent stored with model `claude-sonnet-5`. No tool call or app request marks the handoff; it can be seen only in the session's thread events. What makes the handoff possible in the first place is the planner's `multiagent` roster.